`status: "failed"` on a `tool_result` block ends an async tool call early on the Claude Messages API. An async call is one that was first answered with a `running` result so that its outcome could follow later. The block's `content` has three parts in a fixed order: whatever identifies the work, such as a job ID, then any output not yet sent, then a closing statement.

```json
{
  "type": "tool_result",
  "tool_use_id": "toolu_01",
  "content": "Job 31: 64 of 150 tests done. FAILED test_checkout. This tool call was stopped before it finished. Its outcome is unknown.",
  "status": "failed"
}
```